A marketing coordinator is scripting a product sheet as a Word file and needs copyright, trademark and degree marks in the text. The `docx-js.md` tutorial in the resume-generator demo of anthropics/claude-agent-sdk-demos lists character codes for the `docx` JavaScript library: "2022" (•), "00A9" (©), "00AE" (®), "2122" (™), "00B0" (°), "F070" (✓) and "F0FC" (✗).

The tutorial inserts a symbol with `SymbolRun` among a Paragraph's children, passing the code as `char`:

```javascript
new SymbolRun({ char: "00A9", font: "Arial" })   // Copyright ©
```

The coordinator would look up "2122" for ™, "00AE" for ® and "00B0" for °. One caution applies to "2022": the same tutorial says never to use unicode symbols to make bullet lists, which should come from a numbering configuration with `LevelFormat.BULLET` instead.